**Q: Can I export a full year of audit logs from the Enterprise Admin Console in one go, and will the file download in my browser?**

A year is out of range. The audit log export for a Claude Desktop 3P deployment accepts only dates within the past 180 days. Delivery is by email: after an Owner or Primary Owner clicks **Export logs** under **Compliance** on **Organization settings > Desktop 3P > Telemetry & updates**, chooses the dates, and clicks **Export**, a message arrives with a download link for the zipped CSV file. That link stops working after 24 hours, so download the file within a day of receiving it.